**I just installed a plugin in Claude Code and it shows as installed, but it's switched off. Did the install break?**

It may be intentional. A plugin's author can use the `defaultEnabled` field to make the plugin start turned off. In that case Claude Code does install it, and it stays off until you enable it yourself. You have two ways to do that. From your shell, run:

```bash
claude plugin enable <name>
```

with the plugin's name in place of `<name>`. Or, inside a Claude Code session, run `/plugin`, open the **Installed** tab, and turn the plugin on from there.